Enterprise Frontier Safeguards (EFS), in beta on Claude Platform on AWS, depends on two kinds of cloud resource: a storage bucket and an encryption key. The bucket is mandatory and must be your own. The key is optional, and a workspace that has no customer-managed key uses an Anthropic-managed key. Both resources are added in the Claude Console on the Data retention page, after selecting **Organization** at the top of that page.